The closing-checklist skill in Anthropic's corporate-legal plugin (claude-for-legal repository) tells Claude to preserve every field that an upstream skill populated. In its example, a "Dunmore consent required, with replacement guaranty condition and 30-day notice" must appear with all three elements (consent, guarantor, notice) and must not collapse to "Dunmore consent to change of control." De-duplication keys on counterparty plus action type, not on the freeform item name, so a Dunmore consent and a Dunmore release remain different items. Duplicate handoffs are merged field by field instead of being overwritten.